**Why a Team organization sees more than one Claude Tag switch**

Adding a bundle or connector directly to a Slack channel changes what a Team plan admin sees in Claude Tag settings. So does switching a channel off on its own page, setting a workspace or channel to **New** on its own page, or having **Legacy (disabled)** on the **Slack** page, a workspace, or a channel. Any one of these is enough: each workspace and channel page then shows its own enable switch and **Claude Tag version** setting, and the **Slack** page shows **Respond in all channels**.